# Glossary: terms behind the release and data status of workflow runs

These entries cover the vocabulary that describes availability and data handling for workflow runs in Claude Managed Agents.

**Workflow.** A program, written by an agent, that runs other agents, collects what each returns, and combines the results.

**Workflow run.** The execution of one workflow. The server performs it in the background.

**Dynamic workflows.** The Managed Agents feature that allows an agent to write workflows and start runs. Its status is beta on every model, whether the agent uses `claude-sonnet-5-6`, `claude-opus-4-8`, or another supported model.

**Beta header.** The means by which Claude Platform opens experimental features and new model capabilities to you ahead of their arrival in the standard API. Dynamic workflows require the one named `managed-agents-2026-04-01`.

**Session.** The Managed Agents resource whose threads hold the work of a run's agents. Sessions are stateful: a transcript stays in place until you delete it.

**Zero data retention (ZDR).** A data-handling status for which Managed Agents, dynamic workflows included, is not eligible. Self-hosted Managed Agents under Legacy ZDR is the exception.

**HIPAA eligibility.** Managed Agents does not have it. The ineligibility extends to every Managed Agents sub-feature, which means that dynamic workflows and the runs they start are not eligible either.

The entries describe two separate properties. Beta is the release status of dynamic workflows, and it is tied to the header that you send. ZDR and HIPAA eligibility describe data handling for Managed Agents and its sub-features.